No browser login is involved when Anthropic's `ant` CLI talks to Claude Models on Google Cloud (Anthropic managed), since `ant auth login` doesn't apply there. What the CLI wants is a pair of identifiers, one for the project and one for the workspace. They can lose to a higher-ranked credential, such as an exported `ANTHROPIC_API_KEY`, and `ant auth status` shows which source won. On the command line the pair is `--google-cloud-project` and `--google-cloud-workspace-id`; in the environment it is `ANTHROPIC_GOOGLE_CLOUD_PROJECT` and `ANTHROPIC_GOOGLE_CLOUD_WORKSPACE_ID`.